**`claude doctor` and the `Managed settings (remote)` line**

`claude doctor` prints a `Managed settings (remote)` line that describes how the fetch of server-managed settings went on that machine. This check requires Claude Code v2.1.248 or later.

```
claude doctor
```

The line gives one of four outcomes:

- The delivered settings loaded.
- The organization has no server-managed settings configured.
- The fetch failed, with the cause and whether a cached policy still applies.
- Claude Code skipped the fetch, with the reason.

If the fetch hasn't finished, the line says it is in progress. Server-managed settings are the organization configuration that Owners set on claude.ai.